Owners of a robot vacuum can follow an in-app walkthrough for error lights and stuck brushes before they contact support. Tickets that still come in are sorted through the Claude API. The developer's routing dashboard starts counting only when a ticket exists, so the walkthrough's effect is invisible.

Self-service deflection rate fills that gap. It is the percentage of potential tickets that self-service options resolve before they enter the routing system, and higher rates indicate effective pre-routing triage. Because it concerns the stage ahead of routing, it belongs to the common success criteria that might be useful whether or not a large language model is involved. Aim for 20–30 percent; top performers achieve 40 percent or higher. The developer can count problems that the walkthrough resolves, divide by all potential tickets, and place the result beside the Claude router's metrics.